**Q: The main plugin-settings skill page got me started, but I'd like more depth on parsing and on how real plugins use these files. Where should I read next?**

The plugin-settings skill, one of the skills in the plugin-dev toolkit in anthropics/claude-plugins-official, includes two reference files with detailed implementation patterns.

The first, `references/parsing-techniques.md`, is a complete guide to parsing YAML frontmatter and markdown bodies. Those are the two parts of a `.claude/plugin-name.local.md` settings file: structured fields between the `---` markers and free-form markdown after them.

The second, `references/real-world-examples.md`, is a deep dive into the implementations of two plugins, multi-agent-swarm and ralph-loop. They keep their state in `.claude/multi-agent-swarm.local.md` and `.claude/ralph-loop.local.md` respectively, and both read those files from hooks.